Option Volatility is a workflow in the Equities & Derivatives area of the LSEG plugin for Claude. It analyzes the vol surface, which is implied volatility laid out across strikes and expiries, and prices specific options with full Greeks, the measures of an option's price sensitivities. It also compares implied versus realized volatility to identify trading opportunities.